**Cowork readiness check**

The Cowork readiness check verifies most of the virtualization requirements that a Windows device must meet for Cowork, the agentic workspace in Claude Desktop, which runs Claude's shell commands in a virtual machine. It installs nothing and needs no sign-in. Administrators preparing a Claude for Government deployment should run it as an administrator, which lets it read the service logon right. It covers most of the requirements, not all of them.